An uploaded archive that turns out not to be a readable plugin marketplace produces a report marked `valid: false` rather than a refused request. Client code therefore has to inspect the report itself, which states whether `marketplace.json` is well-formed, names the plugins that a claude.ai synchronization would skip along with the reasons, and lists the plugins carrying warnings. Claude Enterprise organizations get this report from the Plugins API endpoint `POST /v1/organizations/plugin_marketplaces/validate_archive`, known as Validate Plugin Marketplace Archive.